Anika wrote a clear failure message at the end of her custom clone script, yet a colleague's failed session says a branch is missing and never shows her message.

She operates runners for a Claude Code self-hosted environment, in public beta on Team and Enterprise plans, and her script is the `checkout` lifecycle hook that replaces the built-in clone and fetch. When that hook exits non-zero with a status other than `108` for a repository the session pushes results to, the runner normally fails the session and shows the user the tail of stderr. The exception: if git's `couldn't find remote ref` appears in roughly the last 4 KB of the hook's stderr, the runner reports a missing branch instead.

Anika should check whether a git command in her hook printed that phrase. If the branch does exist, the troubleshooting entry for sessions failing with `couldn't find remote ref` applies.